Nobody at a moving company will act on the test score for its Claude-powered quote assistant. A contractor generated the sample customer messages and the scoring criteria alone, and the dispatch manager, who decides whether the new prompt ships, saw neither.

What the contractor built is an eval, meaning a set of inputs, a way to run the app on them, and a grading method. The `/claude-api build-eval` workflow requires two sign-offs from the person who will rely on it: one on the input examples and one on the grading method. Inputs and a rubric that only look sensible produce an eval that nobody trusts when that person never reviewed them.

The repair is to pause twice. The manager reads the messages and confirms they are the cases that matter, then reads the grades and confirms they measure the right thing.